**Got a curl one-shot for checking a plugin marketplace on GitHub?**

This calls Validate Plugin Marketplace Repository, the Plugins API endpoint for Claude Enterprise organizations that checks whether a marketplace in a public GitHub repository would synchronize into claude.ai:

```bash
curl https://api.anthropic.com/v1/organizations/plugin_marketplaces/validate_repository \
    -H 'Content-Type: application/json' \
    -H 'anthropic-version: 2026-10-21' \
    -H "Authorization: Bearer $ANTHROPIC_API_KEY" \
    -d '{
          "repository_url": "https://github.com/example-org/example-marketplace",
          "ref": "main"
        }'
```

Set `ANTHROPIC_API_KEY` to an Admin API key with the `read:plugins` or `write:plugins` scope, and replace the URL with your own repository. The `ref` value of `main` validates the tip of that branch, and you can omit it. The response is a validation report, and the marketplace is neither connected nor stored.